Halfway through a sales workshop, the trainer, Ingrid, likes to split thirty attendees into small practice groups, send them all a two-minute warning and then close the groups. The company's developer has to support this in a browser video app.

In the Zoom Video SDK for Web, the matching feature client is `SubsessionClient`, which manages subsessions. The API reference in the Zoom plugin's video-sdk skill (anthropics/knowledge-work-plugins) gives it five methods. `createSubsessions(names)` creates subsessions from names, and `openSubsessions(rooms)` opens them. Ingrid's warning goes out through `broadcast(message)`, which broadcasts a message. When practice time is over, `closeAllSubsessions()` closes all of them, with no arguments needed.

Those four methods return `ExecutedResult`. The fifth differs: `getSubsessionList()` returns `Subsession[]`, the array of subsessions, which the developer can read to draw a list of groups on Ingrid's screen.